A key that an organization owns in either AWS KMS or Google Cloud KMS can be used to encrypt certain data at rest on Anthropic's Claude Platform. KMS stands for key management service, the cloud service in which the organization owns the key. The Claude Platform feature that makes use of such a key is called customer-managed encryption keys, or CMEK.